# Before and After: What Zapier Staff Say Claude Cowork Changed

Claude Cowork lets Claude work with a user's local files and complete tasks autonomously. In an Anthropic customer Q&A, three Zapier employees contrasted their earlier ways of working with what Cowork allowed.

## Product marketing

*Before:* Querying the product database, writing messaging docs and building landing pages meant coordinating across three different teams, according to Head of Product Marketing Joe Stych. Homepage concepts needed design handoffs before anyone could evaluate the direction.

*After:* Stych said he does all three tasks in the same session. Because he delegates first-draft homepage concepting to Cowork, leadership sees multiple positioning directions in minutes instead of days.

## Engineering analysis

*With other tools:* AI Automation Engineer Larisa Cavallaro said that in most AI chat tools a user would query Slack, then query Databricks, then manually stitch the results together.

*With Cowork:* She said Cowork can do all of that in a single pass. When she asked it to find operational bottlenecks across engineering, it built an interactive dashboard that quantified inefficiencies. The dashboard covered team-by-team efficiency analyses and cross-functional friction points, plus "hidden productivity drains we hadn't surfaced on our own."

## Influencer marketing

*Before:* Senior Manager of Influencer Marketing Matt Brown described a reporting gap and a team doing retrospective reporting.

*After:* The influencer dashboard he built with Cowork became, he said, the system guiding investment decisions across the entire influencer program. It gives forward-looking guidance on where to reallocate budget, which content performs best and which channels to double down on.